**What runs when a web-triggered GitLab pipeline starts Claude Code on Agent Platform**

A pipeline whose `$CI_PIPELINE_SOURCE` equals `"web"` triggers the example job that runs Claude Code on Google Cloud's Agent Platform. The job first executes `/bin/gitlab-mcp-server || true`. Claude Code is then started with the task from `AI_FLOW_INPUT` (default 'Review and update code as requested'), the `acceptEdits` permission mode, the allowed tools Bash, Read, Edit, Write and `mcp__gitlab`, and `--debug`. This is the script of the `claude-vertex` job in the beta GitLab CI/CD integration, and exact flags may vary by Claude Code version.

```bash
/bin/gitlab-mcp-server || true
CLOUD_ML_REGION="${CLOUD_ML_REGION:-us-east5}" claude -p "Task: ${AI_FLOW_INPUT:-'Review and update code as requested'}" --permission-mode acceptEdits --allowedTools "Bash Read Edit Write mcp__gitlab" --debug
```